**Q: When I restart our self-hosted Claude Code runners, people's cloud sessions get shut down right away. Can a runner keep serving them for a while first?**

Yes. Start the runner with `--defer-shutdown-max-min <n>`. Without this flag, a runner begins its graceful shutdown, called a drain, on the first stop signal. With it, a runner you're restarting goes on serving the sessions it already holds for up to `n` minutes. For example, `--defer-shutdown-max-min 10` gives those sessions up to ten more minutes.

The flag requires Claude Code v2.1.238 or later, and self-hosted environments are in public beta on Team and Enterprise plans. Your host's stop timeout must also cover the deferral: at default settings, allow `n` minutes plus 155 seconds, or leave the flag unset.